**`/diff` with several repositories in Claude Code**

The `/diff` command received two additions in Claude Code 2.1.352. It now has tabs for the repositories of a session, such as a repository that was added with `/add-dir`. It also supports sessions that were started in a folder holding several repositories. Both additions concern sessions that work with more than one repository.

```
/diff
```